**Is `max_tokens: 1` still the way to prime Claude's cache?**

*Our code sends a dummy Messages API request with `max_tokens: 1` and throws away the reply. I assumed 1 was the lowest legal value.*

Zero is accepted, and `max_tokens: 0` is the better choice for warming the prompt cache wherever the request allows it. The API writes the cache at your `cache_control` breakpoint and generates nothing. You have no one-token reply to throw away, you pay for no output tokens, and the request's purpose is unambiguous. A cache write is still charged if the prefix isn't cached yet.

Zero is rejected with `stream: true`, extended thinking (`thinking.type: "enabled"`), structured outputs (`output_config.format`), a `tool_choice` of type `tool` or `any`, and inside Message Batches requests.